A partner edits, and Claude supplies only the first draft: that is how one skill in Anthropic's claude-for-legal repository divides the work on a legal brief. The draft is meant to meet a four-part standard, under which the text fits the case theory, cites the record, follows house style and can be checked. Both the standard and the division of labor come from `brief-section-drafter`, a skill in the litigation-legal plugin.